**Q: Which Adspirer tools are named after a specific platform?**

Eight of the tools in the Adspirer Ads & Performance Marketing Agent plugin, listed on the Claude marketplace, are named for a platform:

```
google_ads
meta_ads
tiktok_ads
linkedin_ads
amazon_ads
chatgpt_ads
google_analytics
klaviyo
```

Six of them end in `_ads` and are named for advertising platforms: Google, Meta, TikTok, LinkedIn, Amazon and ChatGPT. The remaining two are `google_analytics` and `klaviyo`. The Adspirer plugin also has ten other tools, such as `get_campaign_performance` and `monitoring_and_reporting`, which brings its listed total to eighteen.